Whether your organization may use Enterprise Frontier Safeguards (beta) customer-owned storage affects a Google Cloud bucket registration, and the Admin API reports each kind of refusal in `error.details.error_code`:

* Google Cloud Storage isn't available to the organization for this feature, so contact your Anthropic account team: `provider_not_allowed`.
* Anthropic doesn't offer customer-owned storage to the organization, and the `message` either explains why or asks you to reach the account team: `organization_not_eligible`.
* Anthropic hasn't given the organization approval to use customer-owned storage: `grant_required`.